**Q: If a customer goes quiet for a while and then finally answers, I believe claude-for-manufacturing updates the same inquiry instead of closing it and starting over. Have I got that right?**

Yes. On the plugin's intake form, `inquiry_state` has three values: `open`, `stale` and `superseded`. The `customer-inquiry-intake` skill never sets it to `closed` or `declined`. An inquiry that has gone stale waiting on the customer is marked `stale`, and in that state the form requires `stale_since`, a timestamp with zone.

When the customer replies, each answer is recorded in the optional `answers_received` list with its date and its `source_ref`, the pointer to where the answer came from. The contract says that answers revise the existing inquiry and never open a new one.